**I want to test my approval workflow end to end. Which POST seeds a sample increase request?**

None does. The Spend Limits API for Claude Enterprise can list, read, approve and deny spend limit increase requests, but it doesn't create them. A request comes into being when a member clicks **Request more usage** in claude.ai, so your test needs a member to do that.

The request then waits for admin action with a `status` of `pending`. It ends as either `approved` or `denied`, and both statuses are terminal. Once your workflow has resolved a request, another test run needs a new one from claude.ai.